**I've inherited a Ruby service that talks to Claude, and the string `files-api-2025-04-14` shows up in its upload code. My predecessor's notes say uploads require it. Do I have to keep it?**

Those notes are out of date. `files-api-2025-04-14` is the beta header that the Claude Files API used before it left beta, and it is no longer needed. With the Anthropic Ruby SDK at 1.64.0 or later, you can migrate that code to `client.files` and drop the header.

The current form of an upload is:

```ruby
require "pathname"

file = client.files.upload(
  file: Anthropic::FilePart.new(Pathname("report.pdf"), content_type: "application/pdf")
)
```

Confirm that the service runs SDK 1.64.0 or newer before removing the header, because `client.files` without a beta header requires that version.